`error.details.error_code` identifies a Claude Compliance API delete that an organization's compliance settings blocked, as opposed to one blocked by the key's scopes. The value is `organization_requires_own_api_key` or `organization_compliance_restricted`, on a 403 `permission_error`. It can come from `DELETE /v1/compliance/apps/projects/{project_id}` on a project in the new projects experience, or from `DELETE /v1/compliance/apps/chats/files/{claude_file_id}` on one of that project's files. Match on the code, because the two calls word their messages differently.